A travel startup is building an agent that opens hotel websites and reads room availability. The prototype calls the Claude API directly, and production may move to Google Cloud. The lead developer worries that the move will force a model change.

For this she uses the browser and computer use SDK toolsets, Python and TypeScript classes through which Claude operates a browser or desktop that she supplies. Four platforms share one model list: the Claude API, Claude Models on Google Cloud (Anthropic managed), Claude Models on Google Cloud (Google managed), and Microsoft Foundry (hosted on Anthropic).

On all four, the toolsets are in beta through the Messages API for Claude Fable 5.2, Mythos 5.2, Fable 5.1, Mythos 5.1, Fable 5, Mythos 5, Opus 5.6, Opus 5.5, Opus 5, Opus 4.8, Sonnet 5.6, Sonnet 5.5, Sonnet 5, and Haiku 5.5. Whichever of these she prototypes with remains supported after the move.